# Planning exercise: scheduling a plugin rollout to many groups

An administrator of a Claude Enterprise organization wants to open 12 organization-owned plugins to 15 groups each through the Plugins API. Access is controlled by installation settings, written with `POST /v1/organizations/plugins/{plugin_id}/installation_settings/{target}`.

**Count the writes.** One setting per plugin and group makes 12 × 15 = 180 requests. Writes are capped at 60 per minute for the organization, so the work spans about three minutes. The same allowance covers creating a plugin or version, changing the served version, deleting, removing an installation setting, and updating a marketplace. A release running during the rollout slows it down.

**Choose the axis of parallelism.** A separate rule applies on top of the cap: installation-setting writes for one plugin should go out one at a time. When several reach the same plugin together, some can be answered with `503` and `x-should-retry: true`. The plan therefore uses one sequential queue per plugin, with a shared throttle across the queues. A write refused in this way goes back in after a second or two.

**Count the reads.** Verifying the result means listing each plugin's installation settings. `GET` requests draw on a different allowance of 300 per minute for the organization, so this step does not compete with the writes.

**Account for validation.** The administrator also wants to check 25 candidate marketplaces. Validation calls count as reads, and they have an extra limit of 10 per minute across both validation endpoints. The server checks both limits before reading the request body. The 25 checks are spread over three one-minute batches of 10, 10, and 5.